`inference_data_privacy` on the `anthropic_beta_workspace` resource of the Anthropic Terraform provider (public beta) is set with an OAuth token or with an API key that belongs to a user or a service account. An Admin API key is far more limited. It can only set the `safeguards_storage` member to `none`, and only when two conditions both hold: the organization is on zero data retention, and the change doesn't detach storage.